**Prompts that end in `…[truncated]`**

A data analyst at a Claude Enterprise organization measures how long colleagues' prompts to Claude for Word are. She counts characters in the stored prompt text and finds a pile-up near 4,000.

In Claude for M365 telemetry sent to a custom OpenTelemetry collector, each turn's root span, `agent.query`, has two attributes with user-generated content. `user.message` is the prompt, truncated to the attribute size cap of 4,000 characters by default. `document.url` is the URL of the open Office document. For true lengths she should read `user.message_chars`, which records the prompt's length before truncation.

The `otlp_attr_max_chars` configuration key changes the cap, clamped to between 256 and 32,000. The collector and backend must accept values that large, since many truncate or drop over-limit attributes. Access controls and retention should treat the endpoint as holding prompt and document content.